**Q: I'm adding client-side guards before we ship dynamic tools on the Claude Messages API. Which thresholds should they watch?**

Watch four: two counts and two sizes. With tools defined in messages under the `inline-tools-2026-09-15` beta header, exceeding any of them returns a 400 error with `error.details.error_code` set to `available_tools_limit_exceeded`.

- **Deferred tools:** more than 10,000 are available after any message.
- **Late-defined tools:** more than 10,000 tools defined after the first user message are available after any message.
- **Late definition size:** definitions sent after the first user message that are still available after any message add up to more than 4 MB (4,194,304 bytes).
- **Rendered size:** the rendered tool text is larger than 4 MB (4,194,304 bytes).

The first three are measured after any message, so a guard should check each point in the conversation and not only the end.